The cloud logs for a furniture retailer's product-description generator show no entry for a change that a merchandiser swears she made by hand in the Claude Console. The generator runs on Claude Models on Google Cloud (Anthropic managed) and relies on uploaded folders of style instructions.

Both accounts can be true. The folders are Agent Skills, and on this platform Skills API requests are audited by turning on Data Access logs in Cloud Audit Logs. Those logs can miss actions taken in the Claude Console. For Console actions, turn on the Compliance API and read its Activity Feed, which records creation and deletion of Skills and Skill versions.

The retailer needs both sources enabled. If the Compliance API was off when the merchandiser made her change, the feed has no record of it, and that record cannot be recovered.